**Which OAuth endpoints receive a browser preflight**

During connector sign-in from the Claude Office add-ins on a third-party platform, requests for authorization-server metadata and for tokens arrive without a CORS preflight, yet their responses still need `Access-Control-Allow-Origin`. One endpoint needs more. Besides returning that same header, it must respond to the preflight and permit `content-type`, along with every name in the `headers` field of the connector's entry if it shares the remote MCP server's origin. That endpoint is the authorization server's registration endpoint.